A network engineer at a hotel chain has been asked to document how Claude traffic will reach the company's security server once the new inspection feature is switched on. He needs to know the type of connection and whether it carries all requests or only some.

The feature is inference hooks, inline data loss prevention (DLP) for Claude Enterprise, which Anthropic released in beta on August 5, 2026. When an organization turns it on, every inference request routes through a signed WebSocket connection to a security server. An inference request is a request for the model to generate a response. Over this route, Claude sends the prompt and its surrounding context to the server before generation begins and waits for an allow or deny verdict. His document can record both details: a signed WebSocket connection, used for every inference request.